Something is off: Rashid, a lab researcher, switched his Claude Code plugin on in its config, yet it behaves as though it were off. He needs to see what the script actually read.

The debugging advice in the plugin-settings parsing guide (plugin-dev toolkit, anthropics/claude-plugins-official) has three parts. `set -x` enables debug tracing. Echoing the frontmatter, the YAML between the file's `---` lines, and each parsed value to stderr with `>&2` shows what was extracted. A final check warns about unexpected values, such as `enabled` being neither `true` nor `false`.

```bash
set -x  # Enable debug tracing

FILE=".claude/my-plugin.local.md"
FRONTMATTER=$(sed -n '/^---$/,/^---$/{ /^---$/d; p; }' "$FILE")
echo "$FRONTMATTER" >&2

ENABLED=$(echo "$FRONTMATTER" | grep '^enabled:' | sed 's/enabled: *//')
echo "Enabled: $ENABLED" >&2

if [[ "$ENABLED" != "true" ]] && [[ "$ENABLED" != "false" ]]; then
  echo "⚠️  Unexpected enabled value: $ENABLED" >&2
fi
```